A museum's audio guide team has an agent that writes exhibit scripts. The helper code that makes its own Claude API requests worked on a laptop, but some of those requests fail once the code runs in the agent's hosted workspace, even though the key is valid.

The agent runs on Claude Managed Agents, a beta that uses the header `managed-agents-2026-04-01`, and its cloud sandbox has `limited` networking. Code in such a sandbox faces restrictions on which Claude API calls it can make. Certain calls fail with a 400, 403 or 404 error.

The team should compare each failure's status and message with the known restriction errors. Most of the 400 and 403 messages mention the sandbox or restricted network access. A 404 on a file upload or download names no cause, so they should check which organization owns the key. Restricted calls belong outside the sandbox.